Dashboards and alert rules for a brewery's inventory agent all refer to Kubernetes objects that start with `cma-onprem`, because the deployment was first installed at release 0.14.0. The operator would rather not rewrite them and asks whether the old names can survive upgrades.

They can. Releases 0.15.0 and earlier of self-hosted Claude Managed Agents used `cma-onprem` where later releases use `cma-server`. For a deployment first installed at one of those releases, this line in the server values file keeps the earlier object names through every upgrade:

```yaml
earlierNames: true
```

Two things fall outside the setting: the `cma-server` namespace and the `cma-server-image` image are unaffected. Documented commands use the newer object names, so the operator substitutes his own, such as `cma-onprem` for the server's Deployment and Service.